# Conversation: two administrators set up Claude Platform on AWS

Priya and Tomás are reviewing the administrative options for their Claude Platform on AWS organization, beginning with customer-managed encryption keys (CMEK).

**Tomás:** We have a key in Azure Key Vault. Can we register it?

**Priya:** Not here. This platform accepts AWS KMS keys only, which rules out Azure Key Vault and Google Cloud KMS.

**Tomás:** Then any KMS key we own?

**Priya:** It has to be single-region, and it has to sit in the same AWS account and region as the workspace we attach it to. The key policy also needs to grant access to `aws-external-anthropic.amazonaws.com`, the service principal.

**Tomás:** I registered one in the Claude Console and saw no error. Does that prove the policy is right?

**Priya:** It doesn't. The check happens when you attach the key to a workspace, because the attach call does an encrypt/decrypt round. A bad policy shows itself then. You won't find a standalone validation step.

**Tomás:** Is the Console the only route?

**Priya:** The external key endpoints are available too, and IAM actions authorize them.

**Tomás:** Next item. I have the Admin role, so can I turn on the Compliance API?

**Priya:** Only if you also have the `UpdateComplianceSettings` IAM action. With both, you enable it in the Claude Console.

**Tomás:** What do we get afterward?

**Priya:** We can read the Activity Feed and call the Safety Cases API using AWS credentials. Keep in mind that the Safety Cases API is in beta.